A backend developer, Olu, streams long research requests to Claude through the Messages API, and his client gives up before any output appears. With server-side tools, a single streamed call can spend many minutes executing tools in the sandbox before the first token arrives.

The agentic search harness in the Claude Cookbook notebook published on June 25, 2026 handles this by raising the read timeout to 60 minutes in the `anthropic` Python SDK (0.111.0 or later):

```python
import anthropic

client = anthropic.Anthropic(
    max_retries=20,
    timeout=anthropic.Timeout(5.0, read=3600.0, write=600.0, pool=600.0),
)
```

With streaming, `read=3600.0` is a per-event ceiling rather than a limit on the whole response. It therefore only matters for the gap before the first event, which is exactly where Olu's requests were being cut off.